**Q: I recall that the Bedrock agent resource treats a missing custom-tool policy differently from the regular agent, and that the plan doesn't clearly show the risk. Is that so?**

Yes. On the Anthropic Terraform provider's `anthropic_beta_bedrock_agent`, the service fills in a custom tool's `permission_policy` when the configuration leaves it out. If you then edit or move such a tool, a policy that was set outside Terraform is lost, and the plan says only "(known after apply)". By contrast, `anthropic_beta_agent` assigns `{ always_allow = {} }` to a custom tool with no policy and shows that value in the plan. Custom tools on both resources gained `permission_policy` in version 0.2.0, dated 2026-12-15.